An open-source contributor pushes to his own fork, and he has configured that remote as his repository's push default rather than `origin`. He uses Claude Code's `/commit-push-pr` command and wants his push to go through without special handling.

Claude Code 2.1.206 covers this case. Since that release, `/commit-push-pr` auto-allows `git push` to the repository's configured push remote in addition to `origin`. The configured push remote is the one named in `remote.pushDefault`, or the sole remote when only one is configured.

The same release added a check he will notice when working with git worktrees, which are extra working copies of a repository. `EnterWorktree` now asks for confirmation before entering a worktree that lies outside the project's `.claude/worktrees/` directory. If he keeps a worktree elsewhere on disk, he will be asked to confirm before Claude Code enters it.